SEP-2243, "HTTP Header Standardization for Streamable HTTP Transport," is a Model Context Protocol (MCP) proposal created on 2026-02-04 and now in Final status. It mirrors fields of the JSON-RPC request body into HTTP headers, and it backs that choice with a survey of infrastructure. All major load balancers support header-based routing, with HAProxy, NGINX, Cloudflare, F5 and Envoy/Istio named. So do 9 of 11 popular rate-limiting solutions, and most observability solutions can extract data from HTTP headers. The SEP records the design as accepted; the current MCP specification holds the authoritative requirements.